The "Connect to VPN" entry in Anthropic's IT support example shows how Claude handled knowledge base text when grounded with retrieval. The entry has three terse steps: install GlobalProtect from the software center, open GlobalProtect and enter "vpn.ourcompany.com", and log in with AD credentials. Claude's example answer had four steps, splitting the second into opening the application and entering the address. The wording was friendlier and fuller than the entry, while the specifics GlobalProtect and "vpn.ourcompany.com" carried over unchanged. The password entry was likewise rewritten, keeping password.ourcompany.com.